**The 2025-11-25 wording for POST responses**

The 2025-11-25 Model Context Protocol (MCP) specification used SHOULD language for messages sent in response to a Streamable HTTP POST request. The server MAY send JSON-RPC requests and notifications before the JSON-RPC response, and those messages SHOULD relate to the originating client request. SEP-2260 (2026-02-16) set out to tighten this, changing the wording so that the messages MUST relate to that request.